**Keeping the session ID when a Claude Agent SDK run fails**

After a failed run, whether you hold a session ID for resuming depends on the kind of failure. An error result is delivered as a message before the exception, so a loop that records `session_id` has it. A connection failure or process failure produces no result message, leaving nothing to record. The exception has to be caught, because a single-shot `query()` throws in TypeScript, and raises in Python, once it has yielded an error result. Python code uses try/except around the loop; TypeScript uses try/catch:

```typescript
let sessionId: string | undefined;
try {
  for await (const message of query({
    prompt: "List the TypeScript files under src/",
    options: { sessionStore: store },
  })) {
    if (message.type === "result") {
      sessionId = message.session_id;
    }
  }
} catch (error) {
  console.error(`Session ended with an error: ${error}`);
}
```